**Q: We host Agent Proxy ourselves, so I assumed Anthropic doesn't log its calls. And we mostly use claude.ai/code, not Slack. Am I wrong?**

Yes, on both counts. Anthropic keeps service logs of a self-hosted Agent Proxy's calls, and they apply to claude.ai/code sessions as well as Claude Tag sessions in Slack.

The logs include details such as the time, status, user agent, and connecting network address, and in some cases the destination. They also carry organization, environment, session, and account IDs. Anthropic can keep a copy in its analytics systems. Service logs don't follow your organization's data retention period, so setting one doesn't determine when they are removed.